# Two technical skills in WhatsApp Business Skills: readiness compared with deliverability

WhatsApp Business Skills is a plugin made by Automations.app and listed in the Claude marketplace. Its purpose, according to the listing, is planning and optimizing WhatsApp Business messaging, and the listing says its skills cover Cloud API readiness, templates, opt-in, customer support, WhatsApp Flows, click-to-WhatsApp ads, ecommerce, reporting and deliverability. Each skill is a named part of the plugin with its own task. Two of them deal with the technical side of messaging.

| | `whatsapp-cloud-api-readiness` | `whatsapp-deliverability-and-quality` |
|---|---|---|
| Verb in the listing | Review | Diagnose |
| Subject | WhatsApp Cloud API setup | WhatsApp message failures and quality issues |
| Other items named | Permissions, webhook design, staging readiness | Templates, sender-health changes |
| How status appears | Status handling | Status gaps |

The readiness skill examines how an integration is put together. It reviews the WhatsApp Cloud API setup, the permissions, the design of the webhooks, the way statuses are handled, and staging readiness.

The deliverability skill starts from a symptom. It diagnoses messages that fail, problems with quality, gaps in status, templates, and changes in sender health.

Status is where the two descriptions come closest. A request to look over status handling as part of a Cloud API setup matches `whatsapp-cloud-api-readiness`, whereas a request to explain status gaps matches `whatsapp-deliverability-and-quality`. Templates are named in the description of the deliverability skill and also in the plugin's overall summary, while permissions and webhook design are named in the description of the readiness skill.